# Decision guide: changes that affect the proof in the openshell-policy quickstart

The openshell-policy quickstart in Anthropic's claude-quickstarts repository gives no Claude Managed Agents sandbox a worker until `openshell-prover`, NVIDIA OpenShell's solver, proves that its policy allows nothing beyond the ceiling, the signed limit on that agent's network access. Four of the 18 open points in its ARCHITECTURE.md apply to particular changes.

**If the agent will use memory stores or skills,** add a writable `/mnt/memory` to the sandbox image and memory or skill routes to the base policy, then prove the routes. Neither is provided, and such agents fail without them.

**If someone approves a rule by hand, narrows the ceiling or changes a gateway setting,** expect a delay. The change is noticed only at the session's next work item. The document suggests extending the reviewer loop, which lists every sandbox already, to prove those with a changed policy revision and stop any outside the ceiling.

**If `third_party/openshell/proto` is updated,** read `convert.py` again. It covers each field of the OpenShell 0.1.2 endpoint message by name, and it refuses a newer gateway's message containing a field unknown to the vendored proto. A field introduced through a regenerated client is dropped before the proof.

**If OpenShell itself is upgraded,** recall that the design assumes the prover and the enforcer interpret a policy identically, and that manual work uncovered one case where they differed. `test_real_prover.py` pins prover answers, while `make enforce-check` samples enforcer answers. The proposed upgrade gate would run a table of rule shapes through both, evaluating the enforcer's Rego at the pinned version as OpenShell's `runtime_parity` test does.